**Q: I assume I can ignore the handle from `GetHbitmap()` once I have my WPF image for a Zoom video frame. Correct?**

No, you need to release it yourself. In the WPF bitmap conversion recommended by the Zoom plugin's UI Integration Guide for the Zoom Video SDK on Windows, the handle returned by `bitmap.GetHbitmap()` is freed with `DeleteObject(hBitmap)` to prevent a GDI handle leak. The call sits in a `finally` block around the conversion, so it runs whether `CreateBitmapSourceFromHBitmap` succeeds or throws. `DeleteObject` is imported from `gdi32.dll`:

```csharp
[DllImport("gdi32.dll")]
private static extern bool DeleteObject(IntPtr hObject);
```

and the cleanup is:

```csharp
finally
{
    DeleteObject(hBitmap);  // Prevent GDI handle leak
}
```